Half of a hotel group's guest-messaging backend uses the Anthropic Python SDK, while an older Python module still assembles its own HTTP requests to the Claude API. The team wants both halves to show Claude's work under the booking operation that triggered it.

Claude API spans, the OpenTelemetry records of API requests, can be connected to an application's own traces in two ways, and the choice depends on whether the SDK is involved. With the SDK, the call is made from inside one of the application's spans:

```python
with tracer.start_as_current_span("reply_to_guest"):
    client.messages.create(
        model="claude-opus-5-6",
        max_tokens=1024,
        messages=[{"role": "user", "content": "Draft a welcome note"}],
    )
```

Here `tracer` comes from `trace.get_tracer("my-service")`. Without the SDK, the code has to inject the active span's trace context into the request headers itself, using `TraceContextTextMapPropagator().inject(headers)`. The newer code takes the first route and the older module takes the second.